A smart-greenhouse assistant asks sensors for soil readings. When a sensor goes silent there is nothing to report, so the developer marks the tool answer as a failure and leaves its body blank. The whole request then bounces.

In the Claude Messages API, a failed `tool_result` has to explain itself. The rule covers a block with `status: "failed"`, the async tools form, and a block with `is_error: true`. If `content` is missing or empty, the API returns the 400 error ``content cannot be empty if `is_error` is true``. The message names `is_error` even when the block used `status`.

Put a description of what failed into `content`:

```json
{
  "type": "tool_result",
  "tool_use_id": "toolu_soil_1",
  "status": "failed",
  "content": [{"type": "text", "text": "Sensor in bed 4 did not respond."}]
}
```

Use only one of the two failure fields in a block.